**How to act as operator of riv2025-long-horizon-coding-agent-demo**

The repository anthropics/riv2025-long-horizon-coding-agent-demo contains an autonomous agent that uses AWS Bedrock AgentCore and the Claude Agent SDK to build full-stack web apps from GitHub issues. It serves two audiences: attendees who watch a real app being built live, as at re:Invent 2025, and the operator who sets the build up.

**Read the warning first.** Built for the AWS re:Invent 2025 demo, the repository is archived, unmaintained and offered as-is for reference. Its README calls it a starting point, not a production-ready template. It says to review the IAM policies, the agent's command allowlist and the test-verification gates against your own threat model before deploying to any account with real workloads or data.

**Know the Python dependencies.** `requirements.txt` lists `claude-agent-sdk>=0.1.6` for agent sessions, `boto3>=1.28.0` for CloudWatch, SSM and Secrets Manager, `PyGithub>=2.8.1` for issues and PRs, and `opentelemetry-api>=1.20.0` plus `aws-opentelemetry-distro` for trace propagation and CloudWatch delivery.

**Deploy the infrastructure.** Copy the config file, set `AWS_PROFILE`, `AWS_REGION`, `VPC_ID` and `GITHUB_REPO` in the copy, then deploy:

```bash
cp Makefile.local.example Makefile.local
make deploy-infra
```

The README notes that the `agentcore launch/push/build` subcommands are broken, so use `make` targets.

**Do the operator's three jobs.** Configure `PROJECT_NAME`, push the Docker image, and create a GitHub issue to trigger a build.

**Follow the pipeline.** After the issue gets its 🚀 approval, a serverless event-driven chain takes over. `issue-poller.yml` and `agent-builder.yml` hand it to a Docker container on AgentCore, a Git post-commit hook auto-pushes commits to `agent-runtime`, and `deploy-preview.yml` deploys to S3 and CloudFront. The live preview URL appears on the issue.